**Worked example: five kinds of request to Zapia**

Zapia is the AI assistant that the startup BrainLogic offers to Latin American consumers through messaging apps like WhatsApp. It is powered by Claude on Google Cloud. The user and requests below are hypothetical, while the handling of each follows the capabilities described in Anthropic's case study.

1. **Finding a product.** The user writes, in everyday language, that she wants running shoes. Claude analyzes the query, accesses product databases and provides personalized recommendations.

2. **Buying it.** She picks a pair and has a question before paying. Zapia can guide her through the purchase process, answer the question and facilitate the transaction directly in the messaging app.

3. **Getting support.** Later she has a customer service inquiry. Claude enables Zapia to handle various inquiries of this kind itself, and a human agent is brought in only when escalation is necessary.

4. **Locating a nearby service.** She asks for a shoe repair shop in her area. Here Claude draws on BrainLogic's own database, which holds millions of WhatsApp numbers of Latin American businesses, and connects her with a business directly.

5. **Asking about something other than shopping.** Her son needs help with homework. Zapia can assist with schoolwork using regional curricula, and it can also supply entertainment recommendations and news summaries.

Two of these steps rely on data beyond the conversation: product databases for recommendations, and the business WhatsApp number database for local search.